**Verify first, extract second**

Before unpacking the `mcp-publisher` tool, the example GitHub Actions workflows for the preview-stage MCP Registry check the archive's Sigstore bundle, `$archive.sigstore.json`. The expected certificate identity is `https://github.com/modelcontextprotocol/registry/.github/workflows/release.yml@refs/tags/${MCP_PUBLISHER_VERSION}`, where the variable is the pinned release tag, and the expected OIDC issuer is `https://token.actions.githubusercontent.com`. These values go to the `--bundle`, `--certificate-identity` and `--certificate-oidc-issuer` flags of `cosign verify-blob`, and `tar xzf "$archive" mcp-publisher` follows. The cosign tool comes from an installer action pinned by commit SHA:

```yaml
- name: Install cosign
  uses: sigstore/cosign-installer@6f9f17788090df1f26f669e9d70d6ae9567deba6 # v4.1.2
```